A replay gate for continuous integration (CI), a runner, and starter cases that use your own catalog are the three pieces of the eval suite that the Claude for commerce plugin for Claude Code can build. Claude for commerce is an open-source blueprint for commerce agents on Claude. A developer who wants to test a shopping or merchant agent and gate it in CI gets all three pieces by running `/author-commerce-evals`.